Runtime input validation and type safety in an MCP (Model Context Protocol) tool come from Zod schemas, according to the Node/TypeScript guide in Anthropic's mcp-builder skill, which serves projects already on v1 of the TypeScript SDK. A JSON schema is not acceptable for `inputSchema`; a Zod schema object is required.

```typescript
inputSchema: { param: z.string() },
```

Parameters and return values need explicit types, and four fields have to be given explicitly: `title`, `description`, `inputSchema` and `annotations`. Together these are the guide's rules for calling `registerTool`.